**No need to tear down and start over after missed events**

A developer named Tomás wrote recovery logic for his repository-watching bot: whenever it hears that some GitHub pushes were skipped, it drops its connection and subscribes again from scratch.

That logic should go. His bot subscribes through the MCP (Model Context Protocol) Events extension, defined in SEP-3415 (created 2026-10-05, status Final), where the server handles the recovery. Clients resume from a cursor, an opaque string that marks a position in the event stream. When the server has to start later than the cursor it was given, it resets to a position it can serve from, returns that position as a fresh `cursor` together with `truncated: true`, and carries on delivering.

The client never reconnects or resubscribes in response to `truncated: true`. Tomás's bot keeps the subscription it already has and should persist the fresh cursor.